**I left out the residency settings when I created a Workspace on the Claude API. Does that mean inference is locked to the US by default?**

No. When a Create Workspace request (`POST /v1/organizations/workspaces`) omits `data_residency`, the response shows these defaults:

```json
"data_residency": {
  "allowed_inference_geos": "unrestricted",
  "default_inference_geo": "global",
  "workspace_geo": "us"
}
```

The `"us"` value belongs to `workspace_geo`, the geographic region for workspace data storage, which is immutable after creation. Inference is governed by the other two fields. `allowed_inference_geos: "unrestricted"` allows all inference geos, and `default_inference_geo: "global"` is the geo applied when a request omits the parameter.